`user_profile_id` on the `anthropic_beta_workspace` resource of the Anthropic Terraform provider (public beta) attaches a user profile to the workspace. Every inference request through the workspace must then name that profile, and the API rejects a request that names none or a different one. The profile can't be replaced or removed later. It also can't be deleted until every workspace that has it is archived. A workspace and its key must have the same user profile, or both must have none.